**A conversation about refusals and retries on Claude Haiku 5.5**

Two engineers are building a writing tool that streams Messages API responses from Claude Haiku 5.5 (`claude-haiku-5-5`).

**Noor:** Do streaming refusals even apply to Claude Haiku 5.5? I mean the case where a safety classifier stops a response partway for a possible policy violation.

**Tomas:** They do. In the Messages API they're Available for all models, whether you call the Claude API, Claude Platform on AWS, Amazon Bedrock, Bedrock's bedrock-runtime variant, either Google Cloud offering (Anthropic managed or Google managed) or Microsoft Foundry.

**Noor:** Then I'd like another model to answer when that happens. Server-side fallback retries inside the API, which sounds simplest.

**Tomas:** That option isn't available on Claude Haiku 5.5.

**Noor:** What about client-side fallback, where the SDK does the retry?

**Tomas:** It's a partial answer. On Claude Haiku 5.5 it retries only some of the refusals that occur in a stream. The Client-side fallback reference lists which ones, SDK by SDK, so look up the language we use.

**Noor:** So some refusals reach our code regardless.

**Tomas:** Yes, and we detect them from the final stop reason, which is `"refusal"`. In Python:

```python
client = anthropic.Anthropic()
messages = [{"role": "user", "content": "Tighten this paragraph for me."}]

with client.messages.stream(
    model="claude-haiku-5-5",
    max_tokens=1024,
    messages=messages,
) as stream:
    for text in stream.text_stream:
        print(text, end="", flush=True)
    response = stream.get_final_message()

if response.stop_reason == "refusal":
    messages.pop()
    print("\n[This response was stopped. Try rephrasing your message.]")
```

**Noor:** Why remove the message?

**Tomas:** While the declined turn stays in the history, later requests to the same model keep being refused.